**Six stages of thematic analysis in the synthesize-research skill**

Thematic analysis is described as the core method for synthesizing qualitative research in synthesize-research, a skill within the product-management plugin of Anthropic's anthropics/knowledge-work-plugins repository. When Claude reaches the point of identifying themes, the skill has it apply this method: observations are grouped into themes, frequency is counted across participants, the severity of impact is assessed, and contradictions and surprises are noted. The method unfolds in this order.

**Stage 1, familiarization.** All the data is read through, to get a feel for the overall landscape, before anything is coded.

**Stage 2, initial coding.** Each observation, quote or data point is systematically tagged with codes, which are descriptive labels. The skill's advice reads: "Be generous with codes — it is easier to merge than to split later."

**Stage 3, theme development.** Related codes are gathered into candidate themes. A theme captures something important about the data in relation to the research question.

**Stage 4, theme review.** The candidates are checked against the data with three questions. Does each theme have sufficient evidence? Are the themes distinct from each other? Do they tell a coherent story?

**Stage 5, theme refinement.** Every theme is clearly defined and named, and it receives a 1-2 sentence description of what it captures.

**Stage 6, report.** The themes are written up as findings, each with its supporting evidence.